# Post-incident review: a key swap that looked like a missing endpoint

**What happened.** A scheduled job read the Activity Feed of Anthropic's Compliance API with `GET /v1/compliance/activities`. During a configuration change, its Compliance Access Key was replaced with a Developer API key (`sk-ant-api03-...`). From then on, each run received HTTP 404 with this body:

```json
{
  "error": {
    "type": "not_found_error",
    "message": "Not found"
  }
}
```

**Why diagnosis was slow.** The on-call engineer suspected a mistyped URL, and the response fit that theory. A request with no accepted credential gets the same status, type and message as a request for a path that does not exist. Resource IDs play no part, which is why a list endpoint with no ID in its path returned a 404.

A second assumption was that any key problem would produce a 401. The API does return 401 Unauthorized, on every endpoint, when a Compliance Access Key (`sk-ant-api01-...`) or Console Admin API key (`sk-ant-admin01-...`) fails to authenticate. A missing key, or a key of another type, gets the bare 404 instead. Two endpoints depart from that and answer 401 `authentication_error`: `GET /v1/compliance/organizations/{organization_id}/settings` and `GET /v1/compliance/organizations/{organization_id}/security_posture`.

**Resolution.** The team restored the Compliance Access Key and confirmed that it traveled in the right header:

```http
GET /v1/compliance/activities
x-api-key: sk-ant-api01-...
```

**Change to the on-call notes.** On a bare `Not found`, check first that the `x-api-key` header is present and that its value begins with `sk-ant-api01-` or `sk-ant-admin01-`. Compare the path with the Compliance API reference when the header and key are correct and only that one path fails while others succeed.